**Publishing through a symbolic link in Claude Code**

Remote sessions are not always able to approve a card that asks for permission, which was a problem when a publish went through a symbolic link. On January 6, 2027, Claude Code 2.1.361 replaced the card with a refusal and an instruction for Claude to try again from the real path. The tool that behaves this way is the Artifact tool.